**Why bother profiling Claude API spend first? Can't I just switch on every saving feature?**

Most levers won't fit a given workload, and the profile tells you which ones might. In the worked example of Anthropic's cost-optimization cookbook, the majority didn't earn a place. The tool schemas were too small for tool search to save anything. The loops were too short for context editing or compaction to have material to trim. No numeric work existed for code execution to take over. And the levers that came closest on cost each gave back a correct answer. Profiling where your tokens actually go lets you shortlist levers that match the workload instead of optimizing blind.